With twenty minutes before a meeting, Aiko wants to try the legal plugin she installed that morning. Her first command comes back with "Run setup first", and she wonders whether she has time.

She does. Every plugin in Claude for Legal, from Anthropic's repository anthropics/claude-for-legal, has a setup interview that must be run before any other command, and the message means it has not been run yet. The command has the form `/<plugin>:cold-start-interview`. For the `privacy-legal` plugin it is:

```
/privacy-legal:cold-start-interview
```

According to the repository's QUICKSTART.md, setup takes 2 minutes for the quick start or 10-15 minutes for the full version, so either fits Aiko's window. The interview is how the plugin learns her playbook and writes the practice profile that every skill reads.